**Two links my users pasted failed in Claude's web fetch tool: an `ftp://` address and a huge one stuffed with tracking parameters. What's wrong with them?**

Each one trips a different input check in the Claude API's web fetch tool.

The `ftp://` address uses a scheme other than HTTP or HTTPS, which counts as invalid tool input and gives the error code `invalid_tool_input`. A malformed URL gives the same code.

The long link most likely goes over the maximum URL length of 250 characters, which gives `url_too_long`.

Both codes arrive as the `error_code` of a `web_fetch_tool_result_error` inside a 200 response:

```json
{
  "type": "web_fetch_tool_result",
  "tool_use_id": "srvtoolu_a93jad",
  "content": {
    "type": "web_fetch_tool_result_error",
    "error_code": "url_too_long"
  }
}
```

You can catch both cases earlier by checking the scheme and the length of pasted links in your own app.